Hiro is reviewing an architecture proposal that says, "Choose the best way to notify agents and use it everywhere." The fleet includes a serverless backend, desktop agents behind NAT and a mobile agent that runs on battery.

The Model Context Protocol Events extension has no single best mode for such a fleet. SEP-3415 (created 2026-10-05, Final) states that none of its three delivery modes subsumes another:

- A serverless server cannot push, which rules out `events/stream` (a long-lived request) there.
- A client behind NAT cannot receive webhooks, the callbacks registered with `events/subscribe`.
- A battery- or cost-sensitive client should not poll with `events/poll`.

Hiro rewrites the proposal to match a mode to each client and server pair. Servers advertise supported modes per event type in `events/list`, so each client selects from what its server offers.